**Keeping Claude's GitLab activity under one controllable identity**

An organization using Claude Tag with GitLab usually wants to see which activity came from Claude, to choose which groups and projects Claude can reach, and to cut or narrow that reach whenever needed without disturbing teammates' access. Running Claude under its own account achieves all three. Membership is handed out just as it would be for a human colleague, and the identity that holds it is the dedicated GitLab service account.